**What assertion should a test make to prove my chat history isn't breaking Claude API prompt caching?**

Assert that request N's prompt is an exact prefix of request N+1's prompt. Claude API prompt caching is a prefix match, so everything you already sent has to come back byte for byte in the following call. The two payloads are not supposed to be equal: in a growing conversation the later one ends with a newly appended turn, and that tail is the only legitimate difference. Compare just the overlapping part, and remove the `cache_control` breakpoint markers from both payloads first, because a marker that moves forward is harmless. If any other byte in the overlap differs, the cache is invalidated from that position onward.